A principal engineer faces more incoming code changes than her reviewers can read closely, and she asks how another team picked out the dangerous ones. Anthropic's Claude Code team described its answer in "Our PRs doubled every 45 days. Here's how code review kept up", which the December 17, 2026 article "The path to an AI-native SDLC" summarizes.

The team used a classifier to identify risky changes, based on its description of the product and the risks. Claude Approvals, a part of Claude Ship that was in beta at that date, can be used for this job. The team also made design choices, such as starting to reduce the Claude Code CLI's startup path, in order to isolate risk in smaller components. That gives the engineer two levers: classifying changes by risk, and shaping the code so that risk sits in smaller parts.